At what size should an input prompt a change in how Claude is asked to work? The recommended threshold is 20k tokens. Above it, put an extraction step ahead of the main task: Claude copies out relevant passages verbatim, then performs the task. Because the answer is built on text that really appears in the document, incorrect or context-inconsistent output becomes less likely, though not impossible. Among the basic strategies for minimizing hallucinations, this one is known as using direct quotes for factual grounding.